Three checks come before asking Claude to condense a chat history on Amazon Bedrock's `bedrock-runtime` endpoint. First, the request has to go through the InvokeModel API, because the Converse API is not the route for it. Second, the model has to be one of the supported models. Third, the application has to be able to depend on a beta, sent as `compact-2026-09-04`. The feature that these conditions apply to is called compaction on demand.